"I like this pattern, but I want to see what else the same code can draw without ending up with a folder of near-identical files," says a textile designer looking at a generative sketch. Anthropic's algorithmic-art skill, in the anthropics/skills repository, covers this by default. The HTML artifact that it has Claude build includes seed navigation, with prev, next and random buttons. A seed is the number that drives the artwork's randomness, and the skill requires that the same seed always produce identical output. The designer can step to the previous or next seed, or jump to a random one, and each seed gives another variation. All of this exploring happens inside the one artifact, so no extra files have to be created.